**Q: Can Claude check my email and calendar while I'm talking to it by voice?**

Yes, if you have connected those tools. In voice mode, a beta feature for spoken conversations in the Claude apps, Claude can use connected tools such as Gmail, Google Calendar, Google Docs, and Slack. You might ask it to catch you up on your inbox, look at your calendar before a meeting, or summarize a thread, all without leaving the conversation.

Two limits apply. Not every result can be displayed on screen while you are in voice mode, and a request that uses several tools at once can add a short delay before Claude answers. How many tools you can connect depends on your plan: one on Free, more on paid plans.